Two things determine who can reach port 8400 when self-hosted Claude Managed Agents runs under its Docker Compose stack. The first is the Docker Engine version: some releases before 28.3.3 let machines on the host's local network connect to loopback-published ports, so use 28.3.3 or newer. The second is the address on which the port is published, which defaults to the host's loopback, `127.0.0.1`. To choose a different address, edit `.env` and set `CMA_PUBLISH_ADDRESS`.